# Design note: why Claude Code layers its requests

The API's prompt cache reuses the opening stretch of a request, the prefix, when it matches recently processed content. Claude Code arranges each request to suit that rule, placing rarely changing content ahead of frequently changing content.

| Position | Layer | Holds | Commonly changes |
| - | - | - | - |
| First | System prompt | Core instructions, tool definitions | When the set of loaded tool definitions changes |
| Second | Project context | CLAUDE.md, auto memory, unscoped rules | At session start, or after `/clear` or `/compact` |
| Third | Conversation | User messages, Claude's responses, tool results | Every turn |

The last column lists typical triggers and is not exhaustive.

**Position sets the cost of a change.** New material in the conversation layer lands at the end, so the system prompt and project context ahead of it remain cached. An edit to the system prompt has the opposite reach. Everything else in the request follows it, now behind a different prefix, and the whole cache is invalidated.

**Mid-session instructions go at the end.** Plan mode and skill loading both introduce new instructions while a session is under way. Claude Code delivers those instructions as appended conversation messages, which leaves the cached prefix as it was.

That protection covers the instructions only. Each model has its own cache, so a feature that also changes the model starts fresh. `opusplan` can switch between Opus and Sonnet when plan mode is toggled, and a skill whose `model` value applies and differs from the session's current model makes that turn a model switch. A skill with `context: fork` passes the value to a subagent with a separate cache instead.